**I've always figured the slow part of rare disease diagnosis was reading the genome. Is sequencing still the holdup?**

Not according to Professor Daniel MacArthur of the Centre for Population Genomics, a joint initiative of the Garvan Institute and the Murdoch Children's Research Institute. He told Anthropic that generating a sequence of all 3 billion letters of DNA is now straightforward. The bottleneck is interpreting the genetic variants, the DNA differences identified in that sequence. The standard process depends on a small group of experts who pull together information from databases, clinical registries, published literature and computational predictions. MacArthur said this can take many hours per variant, and a single patient may have multiple variants identified. His verdict was, "It just doesn't scale."